# Worked example: moving an advisor setup from Claude Opus 4.7 to Claude Sonnet 5.5

A coding agent uses the Claude API advisor tool (beta `advisor-tool-2026-03-01`), in which the request's top-level model, the executor, consults an advisor model named in the tool. It starts with executor `claude-opus-4-7` and this tool:

```json
{
  "type": "advisor_20260301",
  "name": "advisor",
  "model": "claude-opus-4-8"
}
```

**Starting point.** The pair is valid. Executors `claude-opus-4-7` and `claude-opus-4-8` accept `claude-mythos-5-2`, `claude-fable-5-2`, `claude-mythos-5-1`, `claude-fable-5-1`, `claude-mythos-5`, `claude-fable-5`, `claude-opus-5-6`, `claude-sonnet-5-6`, `claude-opus-5-5`, `claude-opus-5`, `claude-opus-4-8`, `claude-opus-4-7` and `claude-sonnet-5-5`. A debug panel shows the advice by reading `.text`.

**Step 1: the executor becomes `claude-sonnet-5-5`.** Requests now fail with a 400. This executor accepts that same list minus `claude-opus-4-8` and `claude-opus-4-7`, which leaves eleven advisors. Claude Opus 4.6, Sonnet 5 and Sonnet 4.6 would fail as well.

**Step 2: the advisor becomes `claude-opus-5-5`.** In new conversations the pair is accepted, but the debug panel has nothing to show. The `advisor_tool_result` block now holds `advisor_redacted_result` content, whose fields are `encrypted_content` and `stop_reason`. There is no `text` field to read.

**Step 3: the team looks for a readable alternative.** None exists for this executor, because every advisor that `claude-sonnet-5-5` accepts encrypts. The encrypting group is Claude Fable 5.2, 5.1 and 5, Claude Mythos 5.2, 5.1 and 5, Claude Opus 5.6, 5.5 and 5, Claude Sonnet 5.6 and 5.5, and Claude Haiku 5.5.

**Outcome.** The panel displays `stop_reason` only. The agent appends the full `response.content` to `messages` on the next turn, since encrypted advice can be replayed though not read.